**There's a service account ID in our Claude usage report that we never created, and it isn't in the list from the Service Accounts endpoints. What is it?**

It may be an Anthropic-managed service account. In the Claude API's legacy Messages usage report (`GET /v1/organizations/usage_report/messages`), `service_account_id` identifies the service account that made the request, and that can be one Anthropic manages, such as an account that runs Claude Managed Agents sessions. The Service Accounts endpoints do not return those accounts, so a lookup that matches report IDs against that list should allow for unmatched values. The field is `null` if no service account made the request or if you are not grouping by `service_account_id`. New integrations should use `GET /v1/organizations/analytics/usage`.